On demand mode, selected through Claude's Tool access setting, makes Claude search for the right tool before using it. The search adds one interaction, which is why Claude sometimes adds an extra message before it uses a connector (a connected service). In return, the step keeps the conversation from hitting length limits when many tools are connected. All users have this mode on Claude, Cowork, Claude Desktop, and Claude Mobile (iOS and Android).